**Q: I've been estimating for years and I'm skeptical of new add-ons. What is the Verisk XactRestore plugin for Claude supposed to improve?**

The Claude marketplace listing for Verisk XactRestore names three aims for estimating: making it faster, more intuitive, and easier to review. It also gives the intended result, in its words, "so teams spend less time wrestling with software and more time helping homeowners." These are goals stated by the listing. The method behind them is natural-language estimating: the plugin connects Claude to Verisk's XactRestore, a restoration or remodeling professional describes the work that needs to be done, and the estimate is built and refined from that description.